Two separate output tools in Claude Code were merged into one replacement in December 2025. Before version 2.0.64 there was an AgentOutputTool and a BashOutputTool. Version 2.0.64, dated December 10, 2025, removed both of them in favor of a new unified tool, which was named TaskOutputTool.